**Forum answer: "My Admin API script says none of my keys have a workspace"**

*Question.* After I changed `anthropic-version` to `2026-10-21`, `key.get("workspace_id")` returns `None` in Python for every API key that the Claude Admin API gives me. Were the keys detached?

*Answer.* The field moved. In Claude API version `2026-10-21`, API keys stopped returning `workspace_id`, and the value now lives at `scope.workspace_id`:

```python
def workspace_of(key):
    return key.get("scope", {}).get("workspace_id")
```

Two details affect how you read the result. A key in the default workspace has that workspace's ID in `scope.workspace_id`, the same as a key in any other workspace. A key scoped to the organization has no `scope.workspace_id`, so `None` from this function is expected for it.

If your script also reports rate limits, the same kind of silent `None` is waiting there. That version replaced `group_type` with `group.type` in organization rate-limit entries, in workspace rate-limit entries, and in the response you receive after setting a workspace's rate limits:

```python
def limit_group(entry):
    return entry["group"]["type"]
```

I would fix the reads instead of reverting the header. `2026-10-21` is the newest version, following `2023-06-01` and the initial `2023-01-01` release, and Anthropic recommends using the latest version whenever possible. Its guide "Migrating to API version 2026-10-21" shows how to upgrade.